Code written for the experimental tasks feature in the `2025-11-25` release of the Model Context Protocol (MCP) cannot be assumed to exchange task messages with a peer that implements the newer design. Both designs deal with tasks, meaning asynchronous work whose result the client retrieves later, but they are incompatible on the wire. The newer one is the Tasks extension, identified as `io.modelcontextprotocol/tasks`. Its incompatibility with the experimental feature is declared in SEP-2663, a Final-status proposal created on 2026-04-27.